The Website Auditor plugin, according to its Claude marketplace listing, checks and monitors how a website shows up in four AI assistants: ChatGPT, Perplexity, Claude and Gemini. It performs this work alongside a standard technical audit. That audit looks at four areas of the site, which are SEO, security headers, broken links and performance.